Tomás wrote a security checklist for his agent and now wants his nightly job to trigger it on demand. He is searching for a place to register a shortcut.

With the Claude Agent SDK no registration step is needed. His checklist is a skill, a directory holding a `SKILL.md` file, and the name of a user-invocable skill becomes a command automatically. Sending `/security-check` as the prompt works exactly like running a built-in command:

```python
async for message in query(prompt="/security-check"):
    print(message)
```

By default, any skill can be invoked from both sides: Tomás can dispatch it by name, and Claude can choose it when it is relevant. If he wants only one of those paths, he restricts the other through the skill's frontmatter.